`references/api.md` is the PagerDuty API endpoint reference in the `pagerduty-api` skill of Anthropic's claude-tag-plugins repository. It leaves cross-cutting topics to the skill's SKILL.md file: the `From:` header on mutations, bracket array params and curl `-g`, pagination and offset caps, rate limits, the error envelope, and body wrappers of the shape below. In SKILL.md they are found under operation 5, Pagination, Rate limits and Error handling.

```
{"id","type":"<x>_reference"}
```